With a fresh file of cells collected in several batches, a plant scientist wants to check that it is usable, clean it up and train an integration model. The example workflow in the scvi-tools skill of Anthropic's Bio-Research plugin opens with three commands for this:

```bash
python scripts/validate_adata.py raw.h5ad --batch-key batch --suggest
python scripts/prepare_data.py raw.h5ad prepared.h5ad --batch-key batch --n-hvgs 2000
python scripts/train_model.py prepared.h5ad results/ --model scvi --batch-key batch
```

The first command checks data compatibility. The second performs quality control and selects highly variable genes (HVGs), with `--n-hvgs 2000` matching the low end of the 2000-4000 genes that the skill calls for, and writes `prepared.h5ad`. The third trains scVI, the skill's model for unsupervised integration of single-cell RNA data, into `results/`. All three pass `--batch-key batch`; the skill lists specifying a batch key among its critical requirements for integration.